An agriculture startup manages the Amazon S3 bucket behind its crop-advice tool with Terraform. Anthropic's record of the bucket has been deleted, and the engineer wants to revoke Anthropic's access while keeping every stored object.

For customer-owned storage under Enterprise Frontier Safeguards (EFS, in beta on Claude Platform), that means removing only the bucket's roles and their policies. The Terraform file carries the command for it:

1. Open the folder that holds the bucket's Terraform file.
2. Run the removal command from the file's header, with the region and the values used at setup.
3. Expect warnings about `-target`.
4. Confirm that each resource in the plan is an `aws_iam_role` or an `aws_iam_role_policy`.
5. Type `yes`.

A later apply in that folder creates the roles again, which matters if the startup runs applies automatically.